**±200-300bps and ±100bps: testing DCF assumptions**

To show how a discounted cash flow value responds to its inputs, the weighted average cost of capital (WACC) is flexed by ±200-300 basis points (bps) and the terminal growth rate by ±100 basis points, with results laid out in 2-way tables. These figures come from the valuation workflow, Task 3, of the initiating-coverage skill in the equity-research plugin of anthropics/financial-services. The ranges sit among its DCF quality checks, and the 2-way tables are one of its success criteria.